**Q: I picked the drilling style when I set up Anthropic's claude-for-legal law-student plugin, and I figure I'm stuck with it now. Separately, will it force its own outline layout on me?**

Neither is the case. The learning style, drill-me or explain-to-me, is set at cold-start, the plugin's first-run interview, but you can switch it per session.

Case briefs and outlines use your own format. If you have existing outlines, supply them to the cold-start interview, which you run with:

```
/law-student:cold-start-interview
```

That interview covers your classes, your bar jurisdiction and your learning style, and it also takes in study materials such as past outlines.